Jonas builds a host for MCP Apps, the official Model Context Protocol extension for interactive user interfaces, and has feedback he would rather give live than in writing. He has been guessing at when the maintainers talk.

The MCP Apps Working Group runs a tri-weekly Working Session on Wednesday at 08:00 Pacific, lasting 60 minutes. Its purpose is specification review, roadmap discussion and app/host feedback, which matches what Jonas wants to bring. Meetings are listed on the MCP community calendar under the `#mcp-apps-wg` tag:

```
https://meet.modelcontextprotocol.io/tag/mcp-apps-wg
```

Agendas and notes are kept in a public agenda document linked from each calendar entry, so he can read ahead or catch up. Between sessions, the group's Discord channel is `#mcp-apps-wg`.